**Giving a plugin eval case more than a prompt**

Every run of `claude plugin eval`, the Claude Code command that scores a plugin against test cases, starts with nothing in the workspace. A case that depends on existing files, a git repository, a prior conversation or readable fixture directories has to declare that setup. The declaration goes in a `context` block inside a `case.yaml` saved next to `prompt.md`. Two other fields are required there: `name`, and `schema_version` set to `"1.1"`. Plugin evals need Claude Code v2.1.269 or later.

```yaml
schema_version: "1.1"
name: changelog-from-diff
context:
  scaffold_script: fixture.sh
```